**Why two setters on `Sdk::builder()` for Claude tracing?**

*Just curious. Tracing examples for the Anthropic PHP SDK call `setTracerProvider` and then `setPropagator`. Surely the second is a default I'd get anyway?*

It isn't a default in this setup. When OpenTelemetry for PHP is built in code, it registers no propagator, so the builder chain has to supply one alongside the tracer provider:

```php
use OpenTelemetry\API\Trace\Propagation\TraceContextPropagator;
use OpenTelemetry\SDK\Sdk;

Sdk::builder()
    ->setTracerProvider($tracerProvider)
    ->setPropagator(TraceContextPropagator::getInstance())
    ->buildAndRegisterGlobal();
```

A propagator is the OpenTelemetry component that writes trace context into request headers. The one used here is `TraceContextPropagator`, obtained through its static `getInstance()` method. Keep both setters, and run the chain before the first Claude API call that should be traced.